**Q: Productivity plugin: what gets written when I say "remember this" about a project?**

Anthropic's memory-management skill for that plugin gives Claude three instructions. First, create or update the project's own file at `memory/projects/{name}.md`. Second, add the project to Active Projects in `CLAUDE.md`, the compact working-memory file, but only if the project is current. Third, capture its codenames and informal names.

The skill's sample project file shows how the alternate names are kept:

```markdown
# Project Phoenix

**Codename:** Phoenix
**Also called:** "the migration"
**Status:** Active, launching Q2
```

With both names recorded, a request that mentions either "Phoenix" or "the migration" can be decoded to the same project.